Roughly 195k words separate two Claude models that both advertise a 1M token context window, if one predates the current tokenizer and the other uses it. The older kind fits about 750k words, and the newer kind fits roughly 555k words, also expressed as 2.5M Unicode characters. For a smaller reference point, about 150k words correspond to 200k tokens. The dividing line between the two 1M estimates is the tokenizer that Anthropic introduced with Claude Opus 4.7.